During a negotiation, a lender's outside vendor argues that California's consumer privacy law doesn't reach the data because federal financial rules cover it, so the restrictive clauses can go. The lender's counsel needs a clear answer to that argument.

The dpa-review skill in the privacy-legal plugin of Anthropic's claude-for-legal repository addresses this point directly. Its position is that a federal sectoral overlay usually supplies the controlling substantive restriction, not just an exemption from a state consumer privacy law. A Data Processing Agreement that is "exempt" from CCPA under § 1798.145(e) because it is GLBA-covered is still subject to the GLBA restrictions. In the skill's words, "the CCPA exemption moves the governing framework, it doesn't eliminate it."

For that reason the skill also wants a clean carve-out in GLBA-covered agreements, so the CCPA exemption doesn't accidentally waive GLBA-level obligations.